# Prompt evaluation: measuring a Claude prompt instead of guessing

A prompt evaluation workflow, often shortened to "eval," is a systematic procedure for scoring how well a prompt works and then improving it. Its purpose is to replace subjective judgment with an objective measurement. A freshly written prompt may read well, but nobody knows whether it is effective until it has been tested with an objective methodology.

The Claude Academy course on Claude with Amazon Bedrock teaches a typical workflow in five steps:

1. Draft an initial prompt.
2. Create an evaluation dataset of sample inputs.
3. Feed the dataset through Claude.
4. Feed Claude's responses through a grader that scores them.
5. Change the prompt and repeat.

The first step is modest. You write a basic prompt that you intend to improve, with a placeholder where the input will go. In Python, an f-string is enough:

```python
prompt = f"""
Please answer the user's question:

{question}
"""
```

This template has one input, `question`, and serves as the baseline that later versions are measured against. Its quality stays unknown until the remaining steps produce a score for it.

The five steps describe a core process, not a single required implementation. These workflows can be assembled in many different ways, and various open source and paid tools exist for building them. Knowing the core process is what lets a team begin with a simple implementation, such as a short list of questions and one score per answer, and then gradually add more sophisticated evaluation criteria as its needs grow.